"Idle means done" is the rule inside a travel agency's itinerary builder, whose loop quits at the first quiet moment. Trips come back half-planned whenever the agent was waiting on the app for something.

Claude Managed Agents, Anthropic's hosted agent service, reports the state of each run (a session) through status events on a stream. An event loop has exactly two exits:

- a `session.status_terminated` event, or
- a `session.status_idle` event whose `stop_reason` is anything other than `requires_action`.

An idle event carrying `requires_action` is not an exit. The loop keeps going, answering tool-use events whose `evaluated_permission` is `ask` with `user.tool_confirmation` and handling each `agent.custom_tool_use`.

The fix is to inspect `stop_reason` on every idle event before breaking. Leaving the loop does not always mean the session is over: `budget_reached` also triggers the break, yet it is not terminal, and only a budget change or removal resumes it.